Sunita, a database administrator, lets an agent run shell commands against a staging server. Her only safeguard against dropped tables is a sentence in the system prompt, and she wants a check in code before a command executes.

A `PreToolUse` hook in the Python Agent SDK (`claude-agent-sdk`) sees the tool that is about to be executed. It answers under `hookSpecificOutput` with a `PreToolUseHookSpecificOutput`, whose `hookEventName` is `"PreToolUse"`. Four fields are optional: `permissionDecision` (one of `"allow"`, `"deny"`, `"ask"` or `"defer"`), `permissionDecisionReason`, `updatedInput` (a dict) and `additionalContext`.

```python
from typing import Any
from claude_agent_sdk import ClaudeAgentOptions, HookMatcher, HookContext


async def guard_sql(
    input_data: dict[str, Any], tool_use_id: str | None, context: HookContext
) -> dict[str, Any]:
    if "DROP TABLE" in input_data["tool_input"].get("command", ""):
        return {"hookSpecificOutput": {
            "hookEventName": "PreToolUse",
            "permissionDecision": "deny",
            "permissionDecisionReason": "Dropping tables is blocked",
        }}
    return {}


options = ClaudeAgentOptions(
    hooks={"PreToolUse": [HookMatcher(matcher="Bash", hooks=[guard_sql])]}
)
```